The `--log-format` flag belongs to the `ant` CLI worker, the prebuilt command-line worker for `self_hosted` environments in Claude Managed Agents (beta). It sets the format in which the worker writes its logs. Leaving it out gives the default, `text`. Pass `json` when the logs are headed for structured log ingestion.

```bash
ant beta:worker poll --log-format json
```